# Observe mode in Claude Approvals

Claude Approvals reports who still has to approve a GitHub pull request through a check named **Claude Approvals**. In observe mode, that check ends neutral, a result that GitHub counts as passing. The mode is visible in the check's title, which starts with **(observe mode)**.

A neutral ending is the usual result, with exceptions. The check can wait, fail, be withheld, or be missing in cases such as the following four.

**It can wait or fail on changes to its own configuration.** When a pull request changes a policy file (such as `.claude/approvals.yml`) or a classifier file, the check can wait for one person, and that person can be the author. If the change breaks one of those files, the check fails.

**It fails when the default branch's policy file can't be used.** The failure lasts until someone fixes that policy file.

**It can be withheld.** A title that says Withheld means that Approvals is holding back a passing check. One reason is that another open pull request has the same latest commit. The check's summary explains what clears it.

**It can be absent.** A pull request that targets a branch other than the default gets no check, unless it changes a policy or classifier file.

A related title is **Observe mode ended: not evaluated yet**. Pushing a commit, or rerunning the check with the comment `@claude approvals rerun`, gets the pull request evaluated. A pull request with auto-merge on can merge immediately if that evaluation passes.